**I thought the Create Listing for Etsy plugin only made brand-new listings from scratch. Is that all it's good for?**

No, it does more than that. Creating a listing from a photo and a few facts is the headline feature of Create Listing for Etsy, a plugin in the Claude marketplace, but it handles three other kinds of job too. It can add sizes, colours and personalization to a listing. It can copy one of the seller's own listings. And it can write text for a Printify product. So a seller who needs size options, wants to reuse a listing they already have, or sells through Printify can use the same plugin for those tasks.